**Quick list, please: when should I not bother pre-warming the Claude prompt cache?**

Skip the `max_tokens: 0` warm-up request in four cases:

1. **Continuous traffic.** When requests arrive no more than the TTL (the cache entry's lifetime) apart, the first real request warms the cache and later ones hit it. The warm call is a pure extra write.
2. **A small prefix.** If it's short or below the cacheable minimum, the cold-write penalty is negligible.
3. **A varying prefix.** When it differs per request or per user, nothing shared exists to warm.
4. **Speculative warming of many distinct prefixes.** Each one is a ~1.25× write, and the total can cost more than the latency it saves.